Priya leads security at a logistics company with a ten-year-old codebase and a dozen pull requests a day. She wants to stop new flaws from getting in, and she also wants to know what is already buried in the old code.

The Claude Security plugin for Claude Code, kept in the anthropics/claude-plugins-official repository, runs as a GitHub Action in two ways. A repository can use either or both.

The pull request review scans each pull request's changes to catch flaws before they merge. It posts a review, and later its suggested fixes. The scheduled scan covers the whole repository to find flaws in existing code, and its result is a report in the job summary.

Priya's two goals match the two modes, so she sets up both. The plugin's CI documentation advises keeping the `schedule:` trigger in a second workflow whose job has another name.